# Loud and quiet outcomes of the `fallbacks` field

When a safety classifier refuses a Claude API request, server-side fallback (beta) can retry it on another model. Some problems with a `fallbacks` configuration produce an error and others pass silently. This page sorts them under the `server-side-fallback-2026-07-01` beta.

**Rejected with a 400 error**

- A list outside the range of 1–3 entries.
- An entry key other than `model`, `max_tokens`, `thinking`, `output_config`, or `speed`.
- An invalid value that an entry sets on a supported field, such as `speed: "fast"` for a model without fast mode.

Lists carry further requirements. Each entry gets one attempt, in order, must be a permitted fallback model of the requested model, and must differ from the requested model and the other entries once aliases resolve. Every listed model must also accept forced tool use, async tools, and `system` messages if the request uses them. Mid-conversation changes and per-message effort both rely on `system` messages, which Claude Sonnet 5 doesn't support.

**Accepted with no error**

- A request-level `thinking`, `speed`, `output_config.effort`, or `output_config.task_budget` that the fallback model doesn't support. The entry's value wins if present, a supported request value comes second, and otherwise the model's default applies. Only `usage.speed` reveals what an attempt resolved to.
- Per-message effort on Claude Opus 4.8, which ignores it.
- With `fallbacks` set to `"default"`, a model you can't access is dropped, and a model without async tools support is skipped when the request uses them.

Default routing can also end without any retry. The refusal stands when its category has no recommended model, when the category is excluded from server-side fallback, or when dropping inaccessible models leaves none. A requested model that has no fallback models handles the request alone.